docs-search is a connector included in the Synthflow plugin for Claude, alongside the call-review and prompt-review skills. It lets Claude look up Synthflow setup and features, and it works without signing in. Synthflow is an AI voice-agent platform, so the connector is the part of the plugin that Claude uses to find information about how that platform is set up and what it offers.